**Q: I was reading the Cookbook's LlamaIndex image example and the first description just stops at "The diagram uses". Did my page fail to load the rest?**

Your page is fine; that is where the recorded output ends. In the Claude Cookbook "Multi-modal" notebook, published March 8, 2024, the description of the Prometheus paper card image broke off mid-sentence at those words, after listing five main parts of the diagram. It was generated in Python with LlamaIndex's multi-modal class for Claude, set up this way:

```python
anthropic_mm_llm = AnthropicMultiModal(max_tokens=300)
response = anthropic_mm_llm.complete(
    prompt="Describe the images as an alternative text",
    image_documents=image_documents,
)
```

Here `image_documents` holds the loaded `prometheus_paper_card.png`. The one setting passed was `max_tokens=300`, a limit on the response's length in tokens. No model name appears in that code, so the result is one recorded run.